An older Kubernetes install of self-hosted Claude Managed Agents may run its server as a Deployment called `cma-onprem`, and another may run it as `cma-server`. Upgrading from 0.15.0 or earlier means recording which case is yours in the server values file: `true` for the first name, `false` for the second. Choosing `true` also means typing the earlier object names in commands. The setting that holds this choice, and that stays for future upgrades, is `earlierNames`.